For working with Ramp's vendor adoption, pricing, and switching trends at the category level, Claude users have three tools. As their names indicate, `ramp_rate_list_categories` lists the categories, `ramp_rate_get_category_summary` gets a summary for a category, and `ramp_rate_get_category_vendors` gets the vendors in a category. The shared `ramp_rate_` prefix refers to Ramp Rate, one part of Ramp Data, and the three tools are provided by the Ramp Data MCP.